**Formatting variants in exact-match grading**

An exact-match or substring grader compares an eval output with the expected text, which makes it sensitive to differences that do not change the answer. The common ones are casing, whitespace, `4` versus `4.0`, units, thousands separators, markdown fences, and a sentence wrapped around the answer. Any of these can cause a correct response from a Claude application to be marked wrong. Normalising both strings before comparing, or accepting a small list of equivalent forms, removes the problem.